**Removing a Connector Request Block with the Connectors API**

The Connectors API is a beta part of the Claude API. Only Claude Enterprise organizations can use it. Claude Platform (Claude Console) organizations cannot, and neither can organizations that have HIPAA readiness enabled.

One of the objects it manages is the Connector Request Block, which an organization holds against a single connector from the connector directory. Removing that block lets the organization's members ask for the connector again. The operation that removes it is Delete Connector Request Block:

```
DELETE /v1/organizations/connector_request_blocks/{directory_connector_id}
```

The path identifies the block by the connector it applies to. The string `directory_connector_id` is the ID of the connector's listing in the connector directory, and it carries the prefix `mcpd_`. Connector Requests and Connector Request Blocks expose the same value as `directory_connector.id`, so an administrator who already has either kind of object can copy the ID from that field into the path. Each call addresses one directory connector.

The effect of the call is narrow. Once the block is gone, members may request the connector again, and that is the only change. The deletion does not enable the connector. Members who were waiting on it before the call are still waiting after it. An administrator who wants members to be able to ask for a blocked connector again has the right tool in this endpoint, while one who wants the connector switched on will not get that result from deleting the block.